The Modal plugin in the Claude Directory, at https://claude.ai/directory/modal, is the option for cloud GPUs in Claude Science. It matters because Anthropic's cloud, the default place where Claude Science runs code, has no GPUs. Usage through the plugin is billed to your Modal workspace. On Team and Enterprise plans, an Owner adds the plugin first.